Nadia, a technical lead planning a Windows coaching app, has three tasks on her list: fill a camera picker, process the user's own frames, and show the other participants. She wants to know how many steps each takes from the starting object.

In the Zoom Video SDK, objects are reached by traversing from the root `IZoomVideoSDK` instead of being constructed. The Zoom plugin guide in Anthropic's knowledge-work-plugins repository lists these three as the deepest paths, at the maximum depth of 5:

- Enumerating cameras: `IZoomVideoSDK` → `getVideoHelper()` → `getCameraList()` → `IZoomVideoSDKCameraDevice` → `getDeviceId()`
- Raw self video: `IZoomVideoSDK` → `getSessionInfo()` → `getMyself()` → `GetVideoPipe()` → `subscribe(delegate)`
- Remote video display: `IZoomVideoSDK` → `getSessionInfo()` → `getRemoteUsers()` → `user->GetVideoCanvas()` → `subscribeWithView()`

The pipe delivers raw frames to the app's delegate, while the canvas has the SDK render into a window.